**Which access rules apply when Claude queries treasury data in Atlar?**

Access rights tied to a user's role, known as role-based permissions, stay the same when treasury data is queried from Claude instead of from inside the platform that holds it. The audit trail, meaning the record of activity, is also the same one. This claim comes from the Claude marketplace listing for the Atlar connector, which gives Claude the ability to query balances, payments, transactions and other live data in the Atlar treasury platform.